**`parentSettingsBehavior: "merge"` and which hosts it admits**

`parentSettingsBehavior: "merge"` is the Claude Code managed settings opt-in that lets an application pass its own settings, called parent settings, to the Claude Code sessions it starts. Administrators of a Claude apps gateway fleet deploy it so that Claude Desktop can deliver policy, but the opt-in isn't scoped to Claude Desktop. After deployment, every host process that launches Claude Code can supply parent settings, including an Agent SDK application or an IDE extension.

```json
{
  "parentSettingsBehavior": "merge"
}
```